Last week a freight brokerage removed an old carrier-portal credential from its vault and stored a new one. Now it must restore a month-old backup of self-hosted Claude Managed Agents, and the lead developer assumes the old credential is gone for good.

It is back. A restored database contains the secrets as they stood at backup time, and the server is able to use them from the moment it starts. For each vault credential that was replaced or removed after the backup was taken, revoke the earlier credential at the service that issued it, in this case the carrier portal. This step applies on Kubernetes and on Docker Compose, and it comes after the database swap and before the old server is started.